Under 150 words is the limit for a contract summary sent to a business stakeholder over Slack, whereas an emailed one can use the standard template unchanged. Which channel applies is read from `~/.claude/plugins/config/claude-for-legal/commercial-legal/CLAUDE.md`, the configuration file of the commercial-legal plugin in Anthropic's claude-for-legal repository. These delivery rules are the final handoff of the plugin's `stakeholder-summary` skill, which turns a contract review memo into a quick read for someone outside legal.